A yes/no question with no meaningful tradeoff behind it should simply be asked in the conversation, without a structured picker. That is the instruction Claude receives from the confirmation rules of the QuickDesign skill, found in `confirmation-rules.md` of the quickdesign plugin in anthropics/claude-plugins-community. The rules name such questions among the cases where the `AskUserQuestion` tool, which presents clickable options along with their tradeoffs, should not be called.